A university's institutional research officer faces a warehouse with hundreds of tables and worries that documenting it for Claude means describing every one.

The first Bootstrap phase of the data-context-extractor skill, in Anthropic's Data Analyst plugin, narrows the job. The skill tells Claude to begin by asking, "What data warehouse are you using?" Common answers are BigQuery, Snowflake, PostgreSQL/Redshift and Databricks. Claude connects through the query and schema tools that the skill calls `~~data warehouse`, and if it is unclear which tools those are, it checks the MCP tools available in the current session. Next it lists the available datasets or schemas and asks, "Which 3-5 tables do analysts query most often?" Schema details are pulled for those key tables. The officer's main preparation is therefore to know the handful of tables her colleagues use most.